**Q: When I post SQL through the Snowflake SQL API v2, how do I label my queries, set the timezone, or cap how long they run?**

Those are session parameters, passed as string values in the request's `parameters` object. The snowflake-api skill in Anthropic's claude-tag-plugins repository highlights several:

- `QUERY_TAG` (default `""`) attaches free text for auditing, which appears in `QUERY_HISTORY.QUERY_TAG`.
- `TIMEZONE` (account default) sets the session timezone for `TIMESTAMP_LTZ` and `CURRENT_TIMESTAMP`.
- `STATEMENT_TIMEOUT_IN_SECONDS` (account default) is a server-side hard cap on statement runtime.
- `BINARY_OUTPUT_FORMAT` (default `HEX`) accepts `HEX` or `BASE64` for binary columns.

```json
"parameters": { "TIMEZONE": "UTC", "QUERY_TAG": "sql-api" }
```

Numeric settings go in as strings too, since every value in `parameters` is a string.